**Who picks the destination path when I download through Claude's Files API in TypeScript? I can't tell where the file is supposed to land.**

You pick it. `client.files.download(fileId)` gives you a response; your code converts the body to a Node.js `Buffer` and writes it to the path you name.

```typescript
import Anthropic from "@anthropic-ai/sdk";
import fs from "fs";

const client = new Anthropic();

const response = await client.files.download("file_011CNha8iCJcU1wXNR6q4V8w");
const content = Buffer.from(await response.arrayBuffer());
await fs.promises.writeFile("output.txt", content);
```

`"output.txt"` is the caller's choice, so replace it with the path you want. Remember `import fs from "fs";`, which supplies `fs.promises.writeFile`. You need SDK 0.119.0 or later and no beta header. Amazon Bedrock and Google Vertex AI don't have the Files API.